A screenwriting tool's new-account steps include importing a first script. One writer, joining while adding the tool's connector in Claude, spends most of an hour choosing a draft. When she finally clicks allow, the server sends her back to Claude and Claude refuses the redirect.

The cause is a time limit in connector sign-up, part of the beta service for signing in with Claude. Claude's request, the authorization request that asks your server for access to the person's account, lasts 30 minutes. Your server saves that request together with the current time. Just before redirecting, it compares the saved time with the clock. Under 30 minutes, it redirects to the request's `redirect_uri` with the authorization code and Claude's `state`. Past 30 minutes, it sends no redirect and shows a page asking the writer to connect again from Claude. Short sign-up steps help people finish inside the limit.